Whether a key was absent, of an unsupported type, or of a supported type but rejected determines the status that Anthropic's Compliance API sends. Absent and unsupported keys generally lead to 404 `Not found`, except at `GET /v1/compliance/organizations/{organization_id}/security_posture` and `GET /v1/compliance/organizations/{organization_id}/settings`, where the reply is 401 `authentication_error`. A Console Admin API key or Compliance Access Key that does not authenticate gets one answer regardless of endpoint, and that answer is 401 Unauthorized.